**Q: I know Claude Code's settings well. What do the app keys for read limits, user marketplaces and rules like `Bash(curl *)` turn into?**

Claude Desktop on 3P translates all three into Claude Code managed settings for Code sessions:

| Claude Desktop on 3P key | Claude Code policy |
| - | - |
| `blockReadsOutsideWorkingDirectories` | `permissions.blockReadsOutsideWorkingDirectories` |
| `userPluginMarketplacesEnabled` set to `false` | a `strictKnownMarketplaces` allowlist |
| `builtinToolPolicy`, argument-scoped rules such as `Bash(curl *)` | a `permissions.ask` rule for each rule set to `"ask"` |

As managed policy, these take precedence over user and project settings, but a separately deployed Claude Code policy can replace them.